A theater's lighting cue planner has two deployments: Claude Sonnet 4.6 (`claude-sonnet-4-6`) and an older one calling Claude Sonnet 4.5 through Amazon Bedrock. Neither ever returns reasoning on tricky cue sequences, and the developer suspects a bug.

This is the default behavior. Both models think only when the request sets the `thinking` parameter. What they accept differs:

* Claude Sonnet 4.6 supports adaptive thinking, `{"type": "adaptive"}`, in which Claude determines when and how much to think. It also supports legacy manual extended thinking.
* Claude Sonnet 4.5 supports manual extended thinking only, written `{"type": "enabled", "budget_tokens": N}`. N is a target for thinking tokens and must be less than `max_tokens` unless interleaved thinking is used.

The developer can therefore choose either form for 4.6 but needs the manual form for 4.5. Claude Sonnet 4.5 is retired except on Amazon Bedrock (`bedrock-runtime`).